Cold outreach, warm or intent-based outreach, re-engagement, expansion, event follow-up, referral and partner-angle messages are among the sales, partnerships and go-to-market motions that call for outbound email. For these, Claude can draft emails or a 1-, 3- or 7-email sequence using a skill from the Crossbeam Skills plugin in the Claude marketplace. That skill is named `ecosystem-informed-outreach-writer`.